A dental-practice software vendor has HIPAA readiness enabled on its Claude API organization and wants to give Anthropic a record describing each of its end customers. A developer wonders whether treatment details could go into those records.

They cannot. User profiles (`/v1/user_profiles`) hold metadata about your end customers and contain no prompts or outputs. HIPAA-enabled organizations are allowed to use them, but the user profiles API is not a HIPAA-eligible service, so protected health information (PHI) must not be included in the profile data you send.

User profiles are also ineligible for zero data retention (ZDR), both Legacy ZDR and the beta EFS ZDR. Profile data is retained according to Anthropic's standard policy until you delete the profile, so the vendor deletes a profile when it no longer needs it.